**Q: Can I message Claude in the Code tab while it's busy, and does that cost extra? I'd also love to have a session on my second monitor.**

Both were covered by Claude Desktop v19.56994.1 (December 22, 2026), which improved the Code tab in third-party (3P) deployments. Claude briefly answers a message that you send while it works. This does add usage, at one more model call for each such message.

For your second monitor, the same release let a session open in a window of its own. That window has its own sidebar and split view.